Failed patches get thrown away at a company that sells a calendar plug-in, yet its dashboard ranks coding-agent setups by what each try costs. The developer suspects that ranking hides the price of failures.

Cost per passed attempt counts that price by spreading all spend over the attempts that succeeded. Anthropic reported it for 134 repository tasks on Claude Managed Agents, run October 21 to 23, 2026:

- Claude Opus 5.5 alone at `medium` effort: $6.63 USD
- With Claude Haiku 5.5 subagents (delegated helper agents) and no added prompt: $4.86 USD
- With those subagents and a delegation prompt: $4.81 USD
- Claude Opus 5.5 alone at `low` effort: $2.92 USD

The `low` setup was cheapest per success but also passed fewest attempts, 63.0% against 72.1% at `medium`. These are list-price token costs with 5-minute prompt caching and without session runtime.